**Q: I assume Anthropic points one very capable security agent at each pull request with a giant prompt. Is that how it works?**

No. When a pull request is opened at Anthropic, multiple agents review it automatically. Each is designed and scoped to a specific, narrow focus, and each uses RAG (retrieval-augmented generation) for additional context and memory of past incidents.

Deputy CISO Jason Clinton argues in his July 21, 2026 article on Anthropic's AI-native development lifecycle that this is much more effective than "one mega-prompt or super security agent." He gives three reasons. The agents do not share biases and blind spots. If one is compromised or makes a mistake, other reviewers can catch it. Effort also isn't spread too thinly across multiple focus areas.